**Updating the TXT record or `mcp-registry-auth` after a key change**

The DNS TXT record (for DNS authentication) and the `mcp-registry-auth` file (for HTTP authentication) hold the proof record, `v=MCPv1; k=...; p=...`, that the official MCP Registry checks during login. The Registry is in preview. If you regenerate your keypair with an algorithm different from the published one, update whichever of the two you use before retrying `mcp-publisher login dns` or `mcp-publisher login http`. Each login invocation prints an `Expected proof record:` line, and the published `k=` (algorithm) and `p=` (public key) should match it.